The bare edit `{"type": "clear_thinking_20251015"}` is not neutral. Placed in the `edits` list of a Claude API request, this beta context editing strategy (header `context-management-2025-06-27`) sets `keep`, the number of recent assistant turns that retain thinking blocks, to `{type: "thinking_turns", value: 1}`. That value holds on every model. Claude Opus 4.5 and later, for instance, keep all prior thinking by default, but the bare edit overrides that with a value of 1. A model's own default takes effect only when the request has no `clear_thinking_20251015` strategy in it.